# Troubleshooting: a request from a Claude Code cloud session arrives without the network secret

**Symptom:** You stored an API key as a network secret on an Anthropic-hosted cloud environment, expecting Anthropic's agent proxy to attach it, but the API responds as if no key was sent.

**The request comes from the setup script.** A setup script runs before Claude starts working. To send a secret with one of its requests, put `with-network-secrets` in front of the command:

```bash
with-network-secrets curl https://api.example.com
```

**The host is the Anthropic API or a public package registry.** The proxy never adds a secret to requests for these hosts:

* `api.anthropic.com`
* `registry.npmjs.org`
* `jsr.io`
* `npm.jsr.io`
* `pypi.org`
* `files.pythonhosted.org`
* `index.crates.io`
* `proxy.golang.org`

**The request goes to GitHub.** The separate GitHub proxy authenticates GitHub requests, so a network secret is neither attached nor needed.

**The request skips the agent proxy.** Requests to some content delivery networks (CDNs) bypass the proxy and never carry a secret.

**The request is Claude Code's telemetry export.** A secret you add is never attached to that traffic, even when your OpenTelemetry collector requires a credential.

**The request goes to a different subdomain.** On Team and Enterprise plans, the Admin and User roles add secrets to their own environments through a shorter form, where each secret covers exactly one **Host** and `*.` wildcards aren't accepted. A secret saved there for `api.example.com` doesn't match another subdomain. To change a secret's host, delete the secret and add it again.

Check the secrets list as well. A secret marked **Not sent** has a note under it that gives the reason and the fix.